**Design note: extracting JSON with Claude Opus 5.6**

Our service sends a sentence to the Claude Messages API and needs an object with a single `city` string in return. We compared two designs.

**Option A: a tool whose input is the object.** Claude Opus 5.6 doesn't accept forced tool calls, so this design would keep `tool_choice` at `auto` and tell the model in the prompt when to call the tool. The model might answer without a call, so our code would have to check for a `tool_use` block each time. Strict tool use (`"strict": true` in the tool definition) makes each completed call match the tool's `input_schema`, yet the check for a call remains.

**Option B: structured outputs.** This feature produces a response that follows a JSON schema. The schema goes in `output_config.format`:

```json
{
  "output_config": {
    "format": {
      "type": "json_schema",
      "schema": {
        "type": "object",
        "properties": { "city": { "type": "string" } },
        "required": ["city"],
        "additionalProperties": false
      }
    }
  }
}
```

**Decision.** We chose structured outputs, because we want the response itself to be JSON and have no function to run.

**Reading rule.** The parser inspects `stop_reason` before anything else. When the value is `end_turn`, it takes the JSON from the last `text` block in the response's `content`. It does not assume that the first block holds the data. Any other stop reason means the JSON can be missing or incomplete, so the service treats that response as unparsed and records the stop reason.